As a library of Agent Skills for Claude grows, its maintainers need to search it, sort it, mention individual Skills in conversation or written docs, and work out each Skill's job from the name alone. They also want the whole set to look cohesive and professional. All of these goals become easier when the names share one form: a library that already contains `analyze-spreadsheets` would add `process-pdfs` and not `pdf-processing`. Anthropic's Skill authoring guidance recommends exactly this, a consistent naming pattern within the collection.